Forty work orders a day comes to about 1,200 calls a month, and that kind of figure, drawn from the business owner's own numbers, is where a Zapier cost estimate begins. Next the volume is compared with current plans and task allowances at `zapier.com/pricing.md`, never with remembered prices, as Zapier revises tiers and allowances regularly. Last, the owner is told what happens beyond the limit: some plans bill overage, while others pause calls silently. This volume, tier and overage method is what the build-connector skill's Zapier reference in Anthropic's Small Business plugin prescribes for Claude.